Cache reads on Claude Fable 5.2 and Claude Fable 5.1 cost 0.025x the input price, so the length of the pauses decides the prompt cache setting. Pauses that run for minutes call for the 5-minute cache kept warm by keep-alive (refresh) requests. Pauses that approach an hour, with few exceeding it, call for the 1-hour duration. On Claude Fable 5.2, keep-alive requests measured about 4.5% to 19% cheaper than the 1-hour cache, both with 10% of turns paused and with a 6-minute pause before every turn. The 1-hour cache won only at 45-minute pauses before every turn, by about $0.12 USD per 5-report session.